**`connectors()`, `plugins()` and `skills()` under `client.organization().analytics()`**

Three sub-resources of `client.organization().analytics()` in the Anthropic Rust SDK list connector, plugin and skill activity. `connectors().list(ConnectorListParams)` calls `GET /v1/organizations/analytics/connectors` and returns `Page<AnalyticsConnectorActivity>`. `plugins().list(PluginListParams)` calls `GET /v1/organizations/analytics/plugins` and returns `Page<AnalyticsPluginActivity>`. `skills().list(SkillListParams)` calls `GET /v1/organizations/analytics/skills` and returns `Page<AnalyticsSkillActivity>`. Each type is what you get by awaiting the call.

```rust
// a: ConnectorListParams, b: PluginListParams, c: SkillListParams
client.organization().analytics().connectors().list(a).await;
client.organization().analytics().plugins().list(b).await;
client.organization().analytics().skills().list(c).await;
```